**`inferenceBedrockBaseUrl` and `inferenceVertexBaseUrl` consent in Claude Desktop**

`inferenceBedrockBaseUrl` and `inferenceVertexBaseUrl` came under the `trustBootstrapDelivery` consent prompt in Claude Desktop v1.30096.1 (2026-08-13). The change affected only users who had entered the bootstrap (remote configuration) server URL themselves, in Settings or a local config file. They were asked once, and again on any change, to allow a Bedrock or Vertex endpoint delivered by that server. Until they allowed it, the app used the provider's default endpoint. Managed deployments, meaning a bootstrap URL set by device management or `trustBootstrapDelivery: true`, saw no change.